While auditing a large legacy codebase, Mei has Claude Code hand the survey of each module to a subagent, a helper agent that does part of the work and reports back. Some long reports arrive with only their final paragraphs, and she has taken to re-running those jobs by hand with a plea for brevity.

Those reports had hit the output token limit, the cap on the length of a response. Claude Code 2.1.325 (November 13, 2026) improved this case: a subagent cut off at the limit was from then on asked for the whole answer again, more briefly, instead of returning only its end.

Mei checks `claude --version` and moves to 2.1.325 or later. The manual re-runs can stop, though she should expect the repeated answer to be the briefer version.